Copying a file's text into a command by hand has become routine for someone building a grant-application helper for a community garden. They also upload reports, and they can't remember which case needs which path style.

The `ant` CLI treats the two cases differently. To put a file's contents into a string or binary field of the request, use an `@file` reference: a path prefixed with `@` and wrapped in quotes. It works in a document passed on standard input and inside a structured flag value such as `--message`, for example `data: "@./scan.pdf"`.

A flag whose job is to take a file path accepts the bare path, with no `@`. The `--file` flag on the upload command is one of these:

```bash
ant files upload --file ./report.pdf
```